**Throwing away a spoken prompt in Claude Code**

A user who starts dictating in the Claude Code CLI and changes their mind can drop the recording entirely. The microphone turns off, the transcribed words are thrown out, and the prompt goes back to its contents from before recording began, unless the user edited or submitted it in the meantime. This cancel action needs the screen to be free of any open panel, question, or permission prompt. The key to press is `Esc` or `Ctrl+C`.